SCIM provisioning, found on Identity and access in the tenant view of the Claude for Government web portal, supplies the two values that an identity provider needs for directory sync. A tenant administrator opens it, copies the SCIM base URL, and then selects Generate token. The portal shows the token only once. The administrator must copy the token before selecting Done.